**Q: Zoho People connector for Claude: which tools does it expose?**

Four tools appear on the Claude Marketplace listing for the Zoho People MCP connector, the connector that lets AI assistants access and manage employee and HR data using natural language:

- `ZohoMCP_executeTool`
- `ZohoMCP_getFeatures`
- `ZohoMCP_getSchema`
- `ZohoMCP_listTools`

All four names begin with the prefix `ZohoMCP_`. None of them is named after a particular HR area, even though the listing says that the connector can manage employee records, attendance, leave, timesheets and HR-related information. Someone checking the tool list for Zoho People should expect these four names, from `ZohoMCP_executeTool` through `ZohoMCP_listTools`.